Finding the Confluence pages that carry a given label requires the label's numeric ID, which goes into `GET /api/v2/labels/{id}/pages`; swapping the last segment for `/blogposts` or `/attachments` finds those content types. The reverse question, which labels an item has, is answered by that item's `/labels` endpoint, for example `GET /api/v2/pages/{id}/labels`, with equivalents for blog posts, spaces and attachments. For the whole set, with a `prefix` param of `global`, `my` or `team`, the confluence-api skill in Anthropic's claude-tag-plugins repository lists `GET /api/v2/labels`.